**We already have an embeddings index over our tools. I assumed Claude's tool search locks us into regex or BM25. Do we have to drop the index?**

Keep it. The Claude API's built-in tool search tool has two server-side variants, regex (`tool_search_tool_regex_20251119`) and BM25 (`tool_search_tool_bm25_20251119`), but you can also run the search on the client side. Define a custom tool that performs the lookup with your own logic, such as embeddings or semantic search. When Claude calls it, return `tool_reference` blocks, which are pointers naming the tools you found.

The API expands those blocks into full tool definitions the same way it does for built-in search. A complete example is the tool search with embeddings recipe at https://platform.claude.com/cookbook/tool-use-tool-search-with-embeddings.